# Timeline of an RTMS signaling socket in the Zoom plugin's example

The Zoom plugin, a partner-built plugin in Anthropic's knowledge-work-plugins repository, includes an RTMS connection reference with a Node.js example built on `ws` and `crypto`. The stages below trace the signaling socket, which carries control messages, from first webhook to shutdown.

**Webhook received.** The code extracts `server_urls` and `rtms_stream_id`. It computes an ID with `webhookPayload.meeting_uuid || webhookPayload.session_id`, so a meeting or webinar yields `meeting_uuid` and a Video SDK session yields `session_id`.

**Socket opens.** The client sends a handshake containing `msg_type: 1`, `protocol_version: 1`, `client_id`, `meeting_uuid`, `stream_id`, `signature` and `media_type`. Whichever ID was chosen earlier travels in the `meeting_uuid` field.

**Handshake answered, heartbeats begin.** Message type 2 brings the media server address, and message type 12 is a keep-alive ping that gets a type 13 reply echoing the timestamp.

```javascript
switch (msg.msg_type) {
  case 2:  // Handshake response
    connectMediaServer(msg.media_server_url);
    break;
  case 12:  // Keep alive request
    signalingWs.send(JSON.stringify({ msg_type: 13, timestamp: msg.timestamp }));
    break;
}
```

**Backend asks to stop (optional).** A `STREAM_CLOSE_REQ` goes out on this same signaling socket rather than a media socket. The reference's example payload is `{ msg_type: 21, rtms_stream_id: streamId }`. Numeric values for the new message types were not published in the March 2026 changelog, the reference warns, so the protocol definitions are the place to verify the number before it is hard-coded.

**Server confirms.** The backend should see `STREAM_CLOSE_RESP`, and ordinary connection shutdown and cleanup come next.

**Socket closes.** The example's `close` handler logs the code and reason. Any reconnection behavior has to be written there by the app.